**With no budget, what controls how deeply Claude thinks?**

*I'm moving a Ruby app from Claude Opus 5 to Claude Opus 5.6. I never set any effort value, so I expect the default is the same. And where's the dial for thinking depth these days?*

The dial is `output_config.effort` in the Claude API request. It controls thinking depth on Claude Opus 5.6, Claude Sonnet 5.6 and Claude Opus 5.5, where thinking is always on and a thinking budget returns a 400.

The default is not the same across your migration. Those three models default to `medium` effort, whereas Claude Opus 5 defaults to `high`. A request that leaves effort unset therefore goes from `high` on Opus 5 to `medium` on Opus 5.6. If you want `high` after the move, set `output_config.effort` explicitly.